The call came back with a 400 error. A developer at a furniture-rental business, working on Claude Platform on AWS, was trying to have an agent chase late returns every morning, and the cron string looked fine.

One cause to check is the agent itself. Scheduled deployments in Claude Managed Agents (beta) start sessions on a cron schedule, and on Claude Platform on AWS each run creates its session as an IAM role in your AWS account. The agent names that role in `execution_identity`, set to a value of this shape:

```json
{"type": "aws_role", "role_arn": "arn:aws:iam::123456789012:role/example-role"}
```

Creating a deployment for an agent without this field returns a 400 error. The role can be set only when the agent is created, and not in the Claude Console, so an agent that has no role must be replaced by another agent created with one.